Naledi's nephew tells her that getting a spreadsheet file by email each day is primitive and that her cleaning company deserves a real-time link. She only wants the summary she reads over coffee to be correct.

The build-connector skill in Anthropic's Small Business plugin sides with her: "A daily CSV that always works beats a live API that breaks quarterly." A CSV is a plain data file, and it can arrive through a scheduled export, where a system emails or drops a file on a schedule.

The skill's reasoning is that the owner's actual requirement is that their morning brief is right, not that the integration is elegant. A scheduled export has no tokens to expire, no rate limits and no API changes. The limits still apply: a daily file cannot support same-hour needs, and it needs a check that warns loudly when it stops arriving.